Zero matches and a failed search are separate outcomes of the web search tool on the Claude Messages API, and code that reports failures has to keep them apart. When the tool breaks, for example on an internal error, the response holds a single error object with an `error_code`. When the tool runs correctly but no page fits the query, the response still holds a list, only without items. That empty list is the `content` value of the `web_search_tool_result` block.